**Why `data/` is owned by 65532**

Root is not the user inside the containers of a Claude Platform MCP tunnel deployment (research preview, Docker Compose with programmatic access). They run as UID `65532`, and that user must be able to write into the host's `data/` folder. After creating the folders with `mkdir -p mcp-tunnel/{config,data}` and entering the directory with `cd mcp-tunnel`, grant that access with this command:

```bash
sudo chown 65532:65532 data
```